Approving the same safe command again and again leads to prompt fatigue, and Claude Code's built-in mitigation is support for allowlisting such commands. The allowance can apply to a single user, to a codebase or to a whole organization. Responsibility for safety review doesn't move elsewhere: before approving any proposed code or command, the user is the one who has to check it.